**So when `provenance` is null on a user message in a Claude Compliance API local session transcript, that proves a human typed it, right?**

It doesn't. Null `provenance`, the common case, means verified content. On a user message, that means content the client sent in a user turn, which was not necessarily written by a person. On an assistant message, it means content Claude produced during the session.

When `provenance` is set, it is an object discriminated on `type`. `content_unavailable` means the turn's content cannot be returned, so `content` is empty and `reason` says why. `client_asserted` marks assistant history supplied by the client, and `synthetic_marker` marks a marker generated by the endpoint. Write your code to tolerate unrecognized `type` values as well.